Oluwaseun, a freelance game developer, has installed everything and entered his bot's token. He sends the bot a direct message and gets silence.

With the Telegram plugin for Claude Code, the first thing to check is how the session was started. The plugin's MCP server, the program that logs into Telegram as the bot, won't connect unless Claude Code is launched with the channel flag. The session in which Oluwaseun installed and configured the plugin has to be exited, and a new one started like this:

```sh
claude --channels plugin:telegram@claude-plugins-official
```

The plugin's README gives the same advice for a bot that doesn't respond to a DM: make sure the session is running with `--channels`. With the flagged session running, his DM should bring back a pairing code.